**An empty `workflows.predefined_agents` list**

`workflows.predefined_agents` names the existing agents that a dynamic workflow in Claude Managed Agents (beta) may use. When it lists none, the workflow, a program written by the session's agent, defines every one of its agents itself. These are inline agents, and they use the model of the agent that the session runs. A lead on `claude-opus-5-6` with an empty list therefore produces a run entirely on `claude-opus-5-6`. Another model enters a run only by way of an agent you create first and add to this list. The list is part of the `multiagent_20261001` type, unavailable on Amazon Bedrock.